Using an SDK or the `ant` CLI for Claude Enterprise project tagging comes with one requirement and one convenience. The requirement is the latest version of whichever tool you pick. The convenience is that the tool attaches the beta header on your behalf. Code that calls the project tag endpoints without these tools has to set the header itself on each request, not only the first, with the value `ce-project-tags-2026-10-09`.